Did your Rust code really send the `max_tokens` value you intended to the Claude API? The beta Anthropic Rust SDK lets a test check that, using a mock that returns responses you queued and records the requests it received. Here `params` was built with `max_tokens(1024)`:

```rust
let api = MockHttpClient::new();
api.push_message(Message::mock("Hi!"));
let message = api.client().messages().create(params).await?;
assert_eq!(api.last_request().json()["max_tokens"], 1024);
assert_eq!(message.text(), "Hi!");
```

The type is `anthropic::transport::mock::MockHttpClient`, and it requires the `test-util` Cargo feature: `cargo add anthropic --features test-util`.